# How to read the election key in an MCP App widget

An MCP App widget is an iframe that Claude mounts whenever it calls a tool that renders the app. Repeated calls leave several live copies in the conversation, and the supersession pattern lets older copies disable themselves. Each copy first needs two values from the host: an instance ID and the election key that the server returned in the tool result's `structuredContent`. These steps use TypeScript and `@modelcontextprotocol/ext-apps`.

1. Declare the shape your server returns. The SDK types `structuredContent` on the `toolresult` event as `Record<string, unknown>`, so you cast it yourself.
2. Add the `toolresult` listener ahead of `await app.connect()`.
3. Accept the key only when `createdAt` is a finite number, keep `seq` only if it is finite too, mark the key final and announce it.
4. Once connected, take the instance ID from `hostContext.toolInfo`, with a random UUID as the fallback.

```ts
import { App } from "@modelcontextprotocol/ext-apps";

type CartResult = { items?: string[]; createdAt?: number; seq?: number };

const app = new App({ name: "cart-demo", version: "1.0.0" });

let keyFinalized = false;
let orderKey: number | undefined;
let seq: number | undefined;

app.addEventListener("toolresult", (params) => {
  const sc = params.structuredContent as CartResult | undefined;
  if (sc && Number.isFinite(sc.createdAt)) {
    orderKey = sc.createdAt;
    seq = Number.isFinite(sc.seq) ? sc.seq : undefined;
    keyFinalized = true;
    announce();
  }
});

await app.connect();
const hostContext = app.getHostContext();
const instanceId = hostContext?.toolInfo?.id ?? crypto.randomUUID();

const channel = new BroadcastChannel("my-app-cart-supersede");
function announce() {
  channel.postMessage({ type: "hello", instanceId, orderKey, seq });
  channel.postMessage({ type: "born", instanceId, orderKey, seq });
}
```

This listener has one limit. When the event arrives without a key, `announce()` is never called, and the widget remains live after a newer copy shows up.